HTTP timeouts are the reason that the Anthropic SDK insists on streaming when a Claude Messages API request asks for a large token limit. A flow of server-sent events holds the connection open during the response. A developer who raises `max_tokens` to something like 128000 should therefore move the request from `client.messages.create()` to the SDK's streaming call, which the Python SDK names `client.messages.stream()`.

```python
client = anthropic.Anthropic()

with client.messages.stream(
    max_tokens=128000,
    messages=[{"role": "user", "content": "Write a detailed analysis..."}],
    model="claude-opus-5-6",
) as stream:
    for text in stream.text_stream:
        print(text, end="", flush=True)
```